Errors returned by the Claude API can be shaped separately from normal results when you use the Anthropic CLI (`ant`). The two controls for regular output, `--format` for the format and `--transform` for a GJSON path, each have a counterpart that acts on error responses. To set how an error is printed, use `--format-error`. To extract part of it, use `--transform-error`.

```sh
ant models list --format jsonl --format-error yaml
```